**Briefing: What the ZipRecruiter Plugin's Claude Marketplace Listing Specifies**

*Subject.* This briefing covers the ZipRecruiter plugin for Claude, with attention to its named tool, its sample prompts and its conditions for applying.

*Tool.* Exactly one tool is named in the plugin's Claude marketplace listing: `search_jobs`.

*Sample prompts.* The listing gives three examples of what a user might type. Two of them are searches: "Find part time warehouse jobs near me" and "Find remote customer service jobs that pay at least $20 an hour". The third, "Apply to the second job", asks Claude to begin an application for one particular job.

*Account requirement.* Applying involves a ZipRecruiter account. After finding a job they like, users either sign in to an existing account or create a new one, and then apply directly in the chat.

*Exception for company-hosted jobs.* Not every application ends inside Claude. Where a job is hosted on a company's website, the user completes the application on that company's site. A request such as "Apply to the second job" can therefore end in either of two places: in the chat, or on the company's website if the second job is hosted there.

*Points to retain.* The listing names one tool, `search_jobs`, and shows three example prompts. A ZipRecruiter account is part of applying, and company-hosted jobs are finished on the company's own site.